Managed agents on Claude Platform take the "hosted by Anthropic" idea behind server tools and apply it to the entire agent. A server tool, such as web search, code execution or web fetch, is a single capability that the developer declares and Anthropic runs on its infrastructure. Managed agents scale the same idea up, so that Anthropic's hosting covers the whole agent instead of just one tool.